A logging middleware registered ahead of a timing middleware on an Anthropic SDK client wraps the timing one. Middleware here means a function whose "before" code runs ahead of the call to the next handler and whose "after" code runs once that call returns.

```python
from anthropic import Anthropic

# logging_middleware and timing_middleware are your own functions
client = Anthropic(middleware=[logging_middleware, timing_middleware])
```

With this Python client the four steps run as follows:

1. Logging "before" code.
2. Timing "before" code.
3. Timing "after" code.
4. Logging "after" code.